For a Zoom Apps SDK capability to work, the matching OAuth scope has to be enabled in Zoom Marketplace, as the Zoom plugin's zoom-apps-sdk skill explains. An app that reads meeting or user context (`getMeetingContext`, `getUserContext`), lists participants (`getMeetingParticipants`), shares itself or invites users (`shareApp`, `sendAppInvitation`), opens a URL (`openUrl`), starts Layers API rendering (`runRenderingContext`) or triggers In-Client OAuth (`authorize`) needs the same scope in every one of these cases: `zoomapp:inmeeting`.